**`/zra/team/{teamId}/team_managers` (Zoom Revenue Accelerator API)**

`/zra/team/{teamId}/team_managers` is the path where the Zoom Revenue Accelerator API manages the managers of a team, with `{teamId}` standing for the team's ID. GET lists the team managers under the operation ID `ListTeamManagers`. POST assigns them under `AssignTeamManagers`, and DELETE unassigns them under `UnassignTeamManagers`. The three operations are part of the Teams tag in the endpoint inventory of the partner-built Zoom plugin in anthropics/knowledge-work-plugins.